Confirmation prompts before every action on certain sites in Claude Desktop's built-in browser come from Anthropic's site-safety list, which flags those sites for confirmation. Third-party (3P) deployments on the default `builtinBrowserDefaultDomainPolicy: "allow"` started seeing them with v2.9939.2 on 2026-09-24. To skip the prompt for a flagged site, an administrator lists it in `builtinBrowserAllowedDomains`, which takes effect under `"block"`. Neither `"allow"` nor `"block"` opens a site that the site-safety list blocks outright.